An approved organization can link its cloud account correctly and still find that an Anthropic program doesn't work on the platform where it calls Claude. One cause is a platform that doesn't offer the program, and no link changes that. Before linking in order to use the Cyber Verification Program, which gives approved organizations more access, look up the list of platforms that offer it in the Claude Help Center. Program availability is one of the things to plan for with a linked cloud account.